**Adding workers to read flagged messages faster**

*On Claude Platform on AWS, I hit 429 errors reading Safety Case messages. Would splitting the job across several IAM roles raise the ceiling?*

No, because the limit belongs to the organization. On Claude Platform on AWS and Claude Models on Google Cloud (Anthropic managed), the Safety Cases API (beta) lets your organization send 40 message reads per minute, and reads over that limit return a 429 error. Pace the workers so that their combined rate stays within 40 per minute. While you're in that code, check the headers too: on these two platforms, leave `anthropic-user-profile-id` out of every message read, since any read that sends it fails.